A wine shop's staff keep refining how Claude Sonnet 5 files tasting notes into JSON. Their developer batches every edit into rare releases, fearing that each tweak will slow the next request.

Only some edits have that effect. With structured outputs on Claude 5.5 and earlier models, including Claude Sonnet 5, the Claude API compiles the JSON schema into a grammar and caches it for 24 hours from last use. Changing the schema's structure invalidates that cache. Changing only `description` fields does not.

```json
{
  "type": "object",
  "properties": {
    "grape": { "type": "string", "description": "Main grape variety" }
  },
  "required": ["grape"],
  "additionalProperties": false
}
```

Rewording `"Main grape variety"` leaves the cached grammar valid, so such changes can ship freely. Adding a `region` property alters the structure, and the first request with the new schema waits while the grammar compiles.